Once spending hits the monthly spend limit set for Code Review in Claude Code, reviews are skipped until the next billing period begins, unless an Owner raises that limit earlier. You can identify this cause from Claude's comment on the pull request: it starts with "⚠️ Code review skipped" and includes the phrase "has reached its monthly code review spending cap".